An office manager at an architecture firm has been asked to let Claude read the project briefs kept in Notion. Her first thought is to hand over her own Notion login, or to ask one of the senior architects to lend theirs.

Neither is needed with Claude Tag. Its Notion connector signs in with Claude's own credential, not with the credential of any person at the firm. That credential is the secret of an internal integration created in Notion, and it goes into the field labelled "Claude's integration secret" when the connector is added under **Organization settings > Claude Tag > Claude's connectors**. What Claude can reach is set by sharing specific pages or databases with that integration, so she shares the project briefs with it. Anything left unshared stays out of Claude's reach.